Anthropic on AWS and AWS Samples are the two additional resources listed in the Claude Cookbooks README (GitHub repository anthropics/claude-cookbooks). Anthropic on AWS is the aws-samples/anthropic-on-aws repository, which has examples and solutions for using Claude on AWS infrastructure. AWS Samples is a collection of code samples from AWS that can be adapted for use with Claude. The README notes that some of those samples may require modification to work optimally with Claude.